With Claude Opus 5.6, fast mode coverage splits by API. Fast mode runs the model with faster inference at premium pricing. Through the Messages API, it is available on Claude Models on Google Cloud (Anthropic managed) and on Claude Models on Google Cloud (Google managed). Through Managed Agents, only the Anthropic managed platform has it. Claude Opus 5.6 does not appear in the fast mode listings of the Claude API or Microsoft Foundry.